`jti_reused` is the failure reason in Workload Identity Federation for a JWT presented for exchange a second time. By default, identity tokens carrying a `jti` claim are single-use, so every exchange for a Claude API access token needs a JWT that has never been exchanged. The reason appears on the authentication history page in the Claude Console, at `platform.claude.com/keys/workload-identity?tab=history`.